**I added cache diagnostics to my Claude API calls. Do I still need to look at the usage numbers?**

Yes, because the two answer different questions. Cache diagnostics compares a Messages API request with an earlier one, which you identify by passing its response `id` as `diagnostics.previous_message_id`. The `diagnostics` field on the response then reports whether your request changed. That comparison concerns request structure and is independent of whether anything was read from the cache.

Whether the prompt cache actually hit is shown by `usage.cache_read_input_tokens`. Read them as a pair to locate the problem. For example, a reported change with zero cache reads points at your request, while no reported change with zero reads points at a missing cache entry.